AI Fluency for Scientists (beta), from Claude Academy, has learners build three things. The first is a workspace where Claude already knows the learner's research, so it no longer has to be explained. The second is an agent that finds the new papers in the learner's field and reports every week. The third is a benchmark of five tasks that shows whether a new model is better at the learner's own work.